Gordon Wintrob, co-founder and CTO of the insurance platform Newfront, rejects the idea of removing human brokers from insurance. Anthropic's Newfront case study notes that many insurance-tech companies try to solve the industry's inefficiencies through full automation. Wintrob said Newfront sees it differently, because "the insurance industry needs both human expertise and advanced technology." In his description, Newfront's platform uses AI for routine tasks so that brokers can concentrate on strategic guidance and on solving complex problems for clients.